Threshold compaction (beta) has a sibling on Claude Platform called on-demand compaction, and both are supported. Each replaces older conversation context with a summary. With threshold compaction, the API starts the summary by itself once input reaches a token count set on the request. With on-demand compaction, the developer decides when the summary gets written.